# Hook additions in Claude Code 2.1.84 and 2.1.85

A hook in Claude Code is a handler that runs when a named event occurs, such as `PreToolUse` before a tool call. Two releases dated March 26, 2026 extended hooks in four ways.

**A filter on when hooks run.** Version 2.1.85 added a conditional `if` field. Its value is written in permission rule syntax, the same notation used for permission rules, so a hook meant only for git commands could carry this field:

```json
"if": "Bash(git *)"
```

The purpose was to reduce process spawning overhead, because the filter decides whether the hook runs at all.

**Answers supplied by a hook.** `AskUserQuestion` is the tool through which Claude puts a question to the user. In 2.1.85, a `PreToolUse` hook gained the ability to satisfy that tool by returning `updatedInput` alongside `permissionDecision: "allow"`. This enabled headless integrations, which have no interactive terminal, to collect the answers in their own UI.

**A new event for tasks.** Version 2.1.84 introduced `TaskCreated`, a hook that fires when a task is created via `TaskCreate`. The event and its blocking behavior were documented afterwards, in version 2.1.89 (April 1, 2026).

**HTTP handlers for worktrees.** The same 2.1.84 release gave the `WorktreeCreate` hook support for `type: "http"`. An HTTP handler reports the path of the worktree it created through `hookSpecificOutput.worktreePath` in the response JSON.

Running `claude --version` shows the installed version. An installation on 2.1.84 has the task event and the HTTP worktree handler, while the `if` filter and hook-supplied answers arrived one release later, in 2.1.85.